An offline machine, or a platform without a published binary, calls for installing the local Minutes engine by hand rather than relying on the usual first-run download by the extension. Linux users get the CLI from https://useminutes.app, while macOS and Windows users take the free desktop app from that page, which bundles the engine and updates it. A missing engine does not stop the extension from starting and listing its tools; each tool says what is absent. These are the setup notes for Minutes Conversation Memory, a Claude marketplace plugin.